**Q: Do newer Claude versions ever get worse or pricier than the one they replace? I've been assuming newer is always better and cheaper.**

That mostly held in Anthropic's coding measurements, with exceptions. On those coding benchmarks, no upgrade within a model family solved fewer tasks, and most cost less per solved task.

Two upgrades on SWE-bench Pro problems cost more per solved task while solving more of them: Claude Opus 4.8 to Claude Opus 5, and Claude Fable 5.1 to Claude Fable 5.2 at `high` effort.

Research showed the opposite tradeoff. On the DeepResearch Bench II research benchmark, Claude Fable 5.2 was cheaper per task than Claude Fable 5.1 at each effort level, but its score was lower. Test the upgrade on your own tasks before switching.